Strings such as `requests_per_minute` or `input_tokens_per_minute_cache_aware` tell a developer which kind of organization rate limit a configured number belongs to in the Claude API. They are example limiter types. Such a string appears in the field named `type`, next to a number field named `value`, on the `OrganizationRateLimitValue` object.

```
OrganizationRateLimitValue object
  type: string
  value: number
```